**Q: I ran `sudo apt remove claude-code` on my server. That's the whole uninstall, isn't it? And is dnf the same?**

That command is only half of it. Uninstalling Claude Code with apt or dnf means removing both the package and the repository configuration.

With apt, remove the package, then the repository list file and the signing key:

```bash
sudo apt remove claude-code
sudo rm /etc/apt/sources.list.d/claude-code.list /etc/apt/keyrings/claude-code.asc
```

With dnf, remove the package, then the repository file:

```bash
sudo dnf remove claude-code
sudo rm /etc/yum.repos.d/claude-code.repo
```

The package is called `claude-code` in both package managers. The difference lies in the cleanup, where apt has two files to delete and dnf has one.